Memory store contents in Claude Managed Agents (public beta) are handed back verbatim in future contexts, which rules the feature out for API keys, tokens and other credentials. A memory store keeps text documents across sessions, so a key written to it once is replayed into each later session that mounts the store. Secrets should be supplied as vault `environment_variable` credentials instead. When a secret has already reached a store, two actions clean it up: delete the memory that holds it, and redact the affected memory versions, the immutable snapshots recorded at each change.